The `stop_reason` field appears in every successful response from the Claude Messages API and states why Claude stopped generating. It differs from an error: an error means that the API failed to process the request, while `stop_reason` describes how generation ended on a request that succeeded. Application code reads the field to choose among four next steps, which are using the response as-is, continuing the conversation, retrying, or falling back to another model.